**Shell commands that fail in a Cowork connected folder**

Two groups of commands behave differently inside folders connected to Cowork in Claude Desktop. The first group fails outright: `git clone --local`, `ln` and `cp -l`. The second group reports an error and carries over just one name per hard-linked file: `tar x`, `rsync -H`, `cp -a`, and `mv` into such a folder. Both follow from v7.37095.0 of 2026-11-24, which made Cowork shell commands refuse new hard links there. Making a copy of the file is the way around it.